# Get Tunnel: reading one MCP tunnel through the Admin API

Anthropic's Admin API includes an endpoint named Get Tunnel, reached at `GET /v1/organizations/tunnels/{tunnel_id}`. Given an ID, it looks up one MCP tunnel belonging to the caller's organization and returns that tunnel's record. The endpoint is deprecated. It will be removed once a migration window ends, and `/v1/tunnels` on the Claude API takes its place.

## What the request carries

The URL has a single path parameter, `tunnel_id`, a string holding the ID of the tunnel to fetch. Two headers are defined for the call. The first, `anthropic-version`, is an optional string. The second, `anthropic-beta`, is an array of `AnthropicBeta` values, and existing integrations send `mcp-tunnels-2026-05-19` in it during the migration window.

## What a success looks like

The return type is a `BetaOrganizationTunnel` object. The example response with HTTP status 200 shows seven fields:

- `id`
- `archived_at`
- `created_at`
- `display_name`
- `domain`
- `type`
- `workspace_id`

## What a failure looks like

One error code is listed specifically for Get Tunnel: `sandbox_egress_restricted`, which arrives with HTTP status 403. A client finds this code in the response body, as the value of `error.details.error_code`. That code is not the only way the call can fail, because the general HTTP errors that any Claude API method can return apply to this endpoint too.